Who makes a tool call determines whether it may receive a running result in the Claude Messages API. Under programmatic tool calling, code that Claude wrote issues the call, and such a call can't be async. Replying to it with `status: "running"` returns a 400 error containing ``a `tool_result` for a call made by a program``. A slow tool avoids this when Claude calls it directly, which happens if the tool's `allowed_callers` field is left out or has the value `["direct"]`.